Carlos, a mid-level lawyer, is handling a master services contract with an auto-renewing order form. He doesn't want two overlapping write-ups to reconcile, and he suspects that one clause is beyond what he may approve himself.

The `/commercial-legal:review` skill in Anthropic's Commercial Counsel plugin addresses both concerns. Where several review skills apply, Claude is told to follow each one's workflow fully, run them in sequence, and integrate the output into a single memo instead of separate ones. The skill then checks for escalations against the authority matrix in `~/.claude/plugins/config/claude-for-legal/commercial-legal/CLAUDE.md`. If any issue exceeds the reviewer's authority under that matrix, Claude invokes the escalation-flagger skill, which routes the issue and drafts the ask. Carlos ends up with one memo and, if the clause is over his limit, a drafted request.